A finance-minded team lead at a consulting firm wants a line per finished task showing what its agent consumed. His engineers put away finished threads of Claude Managed Agents on Amazon Bedrock, and he asks whether they must tally tokens and searches by hand.

The beta Archive Session Thread endpoint returns the thread, an execution thread within a session, with a cumulative `usage` object, which is null until the thread first runs. The example response shows its shape:

```json
"usage": {
  "active_seconds": 0,
  "cache_creation": {
    "ephemeral_1h_input_tokens": 0,
    "ephemeral_5m_input_tokens": 0
  },
  "cache_read_input_tokens": 0,
  "input_tokens": 0,
  "list_cost": {
    "amount": "2500",
    "currency": "USD"
  },
  "output_tokens": 0,
  "server_tool_use": {
    "web_fetch_requests": 0,
    "web_search_requests": 3
  }
}
```

The engineers can copy token counts, active seconds, list cost and web search or fetch counts from it. `amount` arrives as a string.